Cancellation comments pile up at a meditation app, and a developer wants a quick prototype that sorts them for the product team. Her draft prompt spends three paragraphs describing the JSON she hopes to get from Claude.

One sentence can carry that request if it lists each key along with its shape. Anthropic's customer-feedback example does it this way:

```text
You're a Customer Insights AI. Analyze this feedback and output in JSON format with keys: "sentiment" (positive/negative/neutral), "key_issues" (list), and "action_items" (list of dicts with "team" and "task").
```

The parentheses do the work. They give three allowed values for `"sentiment"`, a list for `"key_issues"`, and the two inner keys of each action item. The comment to analyze follows in quotes.

When the JSON must follow a schema, she should use structured outputs instead, unless she needs more flexibility than a schema allows.